**Three candidate AWS accounts for our EFS platform on Amazon Bedrock: one uses EFS for our own Claude traffic, one has zero data retention, one has neither. Which?**

Take the third. The first two are both ruled out for a company becoming an Enterprise Frontier Safeguards (EFS) platform, which is a company serving Claude to its own end customers through Bedrock.

The reason is what setup does at the account level: it switches off EFS and Enterprise Data Controls for the account you use. On the account that protects your own traffic with EFS, that would turn the feature off there. On the zero data retention account, the same change could end its zero data retention. Use an AWS account meant for your customers' traffic that has neither arrangement, and EFS then goes on only for eligible end customers' Bedrock projects.